**Q: Clicked Finish deployment on the Claude Office add-in. Nobody sees it. How long, and where should they look?**

Allow up to 24 hours. According to the claude-for-msft-365-install setup wizard, that is how long propagation to users can take after a deployment through the Microsoft 365 Admin Center, though it is usually much faster. Once the add-in lands, users find it in Excel, Word and PowerPoint under **Home → Add-ins**. An empty ribbon shortly after you finish the deployment still falls inside that propagation window.